**Filing tickets about a failed call on Claude Platform on AWS, one with AWS and one with Anthropic. What reference do I give each?**

Each response carries two request IDs in its headers, and each support team wants a different one.

Give AWS support the value of `x-amzn-requestid`. This AWS request ID is the primary ID and is indexed in AWS CloudTrail, so it's also the value to search with when you investigate the request through AWS tooling.

Give Anthropic support the value of `request-id`. That Anthropic request ID is the secondary one, and it's the reference to use when you contact Anthropic support.

Recording both headers for every Claude Platform on AWS call means you have the right ID on hand whichever team you end up contacting.